**Completion executor: what runs there and when timing matters**

The completion executor exists once per Anthropic Java SDK client. It starts async requests to the Claude API and processes the responses. Once a call completes, it also runs callbacks that were already chained onto the call's future with methods such as `thenApply`. Timing changes that last rule: a callback added to a future that has already completed executes on whichever thread adds it, not on the completion executor.